**Q: I'm new to TypeScript and setting up my first listener in the email-agent demo from claude-agent-sdk-demos. Which settings do I have to fill in, and which can I skip?**

The settings go in the exported `config` object, whose type is `ListenerConfig`. Four fields are required: `id` is a unique identifier for the listener, `name` is a human-readable name, `enabled` is a boolean that says whether the listener is active, and `event` is the `EventType` to listen for. Only `description` is optional; it explains what the listener does. Here is a valid configuration for Anthropic's email-agent demo that leaves `description` out:

```typescript
export const config: ListenerConfig = {
  id: "urgent_watcher",
  name: "Urgent Email Watcher",
  enabled: true,
  event: "email_received"
};
```